A tutoring platform for schools has wired up two credentials on the Claude API. One is for the workspace meant for zero data retention (ZDR), and the other is for the workspace with 30-day retention that serves ineligible customers. The developer fears the two were swapped in a config file, and reading the config hasn't settled the doubt.

The API response reveals which workspace handled a call. The developer sends one request through each workspace and reads the `anthropic-workspace-id` response header. Its value should equal the ID of the intended workspace, and a mismatch means the request went somewhere else.

Model choice matters while setup is incomplete. Until ZDR access is on for the models that the Platform Zero Data Retention terms cover, the test should use a model that doesn't require data retention. In the ZDR workspace, a covered model returns an error until access is on.